Writing the retry policy for a utility company's data connector, a developer wants one clear rule for server-side failures from Anthropic's Compliance API.

The general rule is exponential backoff, starting at 1 second and doubling up to 60 seconds. It applies to a 500 that lacks `x-should-retry: false`, which is transient, and to 502, 503, 504, and 529 responses.

Four kinds of 503 fall outside it:

- Certain local session 503s (local sessions run on users' machines) that depend on an organization's settings or encryption key rather than on load.
- A 503 whose `error.details.error_code` is `deletion_not_run` and that carries `x-should-retry: false`.
- A 503 whose code is `organization_data_location_unknown`.
- A Security posture 503, which can keep recurring for one organization.

The connector should inspect each 503's endpoint, error code, and headers before treating it as a passing overload.